Two companies with Legacy zero data retention (Legacy ZDR) on Claude Platform want their customer-facing products to run on supported Covered Models, the models that require data retention. One sells a writing assistant where customers type requests and get open-ended replies, which makes it a promptable offering. The other generates product descriptions and has no promptable offering at all. The data retention exemption covers neither product.

Either company can accept separate terms. After the Enterprise Frontier Safeguards (EFS, in beta) application is approved, the Verification Portal offers those terms once an organization is set to **Customer use**. The writing assistant's developer must then give this access only to eligible customers.

The description generator's team has a second route, open only to companies with no promptable offering: ask the account team or Anthropic support for the same access without the terms.